Tomás works in marketing and dislikes new tools that greet him with a blank box. He expects to spend an afternoon assembling instructions, app connections and shortcuts one by one before Claude is useful for his job.

A plugin in Claude Cowork saves him that assembly. It packages the skills, connectors, and slash commands for one role into a single install. Because of that bundle, someone who finishes setup has a starting point for real work and not an empty session. Tomás gets one by typing `/setup-claude` in a new conversation and pressing enter, then picking his role, installing the plugin matched to it, and connecting the tools it uses. Afterward, typing `/` lists the slash commands that the plugin installed.